**Q: Am I right that phone sites, common areas and Zoom Rooms phone setup all sit under `phone:write:admin`?**

Yes, the Zoom plugin's classic scopes reference (`anthropics/knowledge-work-plugins`) lists APIs for all three under that classic OAuth scope. For sites, it has "Create a phone site", "Update phone site details", "Delete a phone site", "Update the site setting" and "Delete a site setting". Common area APIs include "Add a common area", "Update common area", "Delete a common area", "Update common area pin code" and "Generate activation codes for common areas". For Zoom Rooms, the scope covers "Update a Zoom Room under Zoom Phone license" and "Assign calling plans to a Zoom Room", among others.